**One font, from Google Fonts, named up front**

A reply that names its font first and then delivers frontend code built decisively around that one distinctive typeface, loaded from Google Fonts, is the outcome a particular Claude prompt aims for. All three expectations come from the closing line of a font-focused system-prompt block. The Claude Cookbook frontend aesthetics guide (October 21, 2025), whose notebook calls `claude-sonnet-5-5`, presents that block as its typography-only prompt.